**Q: Does deposition-prep only gather documents the witness wrote? That's what I'd assumed.**

The pull is wider than that. Step 2 of the deposition-prep workflow in Anthropic's claude-for-legal litigation-legal plugin draws from the eDiscovery platform (Everlaw, Relativity or DISCO, if connected) and covers four groups:

- documents the witness authored
- documents sent to or from the witness
- documents that mention the witness by name
- calendar entries and meeting notes where the witness was present

Claude is instructed to organize the results by date. It also flags the "hot docs," the skill's term for the documents that matter most for the case theory.